# Decision guide: does this latency lever fit my agent?

A Claude API latency lever can work well and still do nothing for a particular workload. In the Claude Cookbook's latency optimization guide (November 2, 2026), levers were sorted into clear wins that stayed on, levers ruled out, and levers needing a combined test, so that the testing budget went only to the last group. Ten levers were ruled out for the example agent, whose tasks were short conversations made of a few lookups. Those verdicts belong to that agent, but each one suggests a question to ask of your own.

| Lever | Ask | Why the example agent dropped it |
|---|---|---|
| Sending fewer input tokens | Can part of the prompt go? | Most of it was a policy manual the tasks needed |
| Cache pre-warming | Is the prompt long? | It was too short to matter |
| Message threads (not resending the conversation) | Are there many calls per task? | Too few for the per-call saving to add up |
| Background compaction | Do conversations grow long? | Each stayed below a compaction threshold |
| Subagents | Does the work split into independent pieces? | Tasks were lookups in a row |
| Programmatic tool calling | Are calls many or results large? | Few calls, small results |
| No-commentary prompt | Does the agent write between tool calls? | It wrote almost nothing there |
| Per-turn effort | Does difficulty change mid-task? | One job at one difficulty |
| `between_tools` (Sonnet 5.5) | Is there an up-front think to skip? | Replies opened with a lookup |
| Thinking off | Does accuracy hold? | It failed the bar at every effort |

Nine of these were a mismatch between the lever and the shape of the prompt or the task. Thinking off was the exception, since it was rejected on measured accuracy.